**Why the gateway check comes before a Claude Desktop rollout**

An administrator who plans to give users the desktop app through a company LLM gateway should test that gateway against every listed requirement first. The reason is the request path: whether a user works in the Claude tab or the Code tab, the session runs on Claude Code, and Claude Code directs its requests at the gateway. This arrangement applies to Claude Desktop on 3P (third-party). The Claude Code gateway compatibility guide lists the endpoints, headers and body fields that Claude Code uses.